# Claude Cowork for close week: skills, systems and files

Claude Cowork draws on three kinds of setup for month-end finance work: a plugin that supplies skills, connectors that reach the team's systems, and a local folder of files.

The Finance plugin streamlines finance and accounting workflows, from journal entries and reconciliation to financial statements and variance analysis. It includes eight close-week skills, `/variance-analysis` and seven more, each called with a slash command. One of them, `/financial-statements`, produces the income statement, balance sheet and cash flow statement, together with period-over-period comparison and variance analysis. Another, `/close-management`, handles the process side of month-end close: it sequences tasks, manages dependencies and tracks status. For variance commentary the plugin is a head start and can be skipped. Where an admin manages plugins and Finance is not yet available, an ordinary prompt works.

Connectors let Cowork work directly with a team's systems. Trial balances, general ledger (GL) detail and accounts payable (AP) aging come straight from the system of record through the NetSuite connector. Spreadsheets in Drive can be read and written through the Google Drive connector, which also generates slides and pulls supporting docs. Excel models with working formulas are built and edited through the Microsoft 365 connector, which drafts Word memos and PowerPoint decks as well.

The working folder is the third piece. For a variance narrative, the analyst collects the actuals, prior period, budget and chart of accounts in a single folder on their machine and points Cowork at it. That folder serves as both the place Cowork reads from and the place it writes the narrative.